**Multiagent session: when it fits (Claude Managed Agents, beta)**

A multiagent session lets a coordinator agent in Claude Managed Agents delegate tasks to subagents, and it is the better choice over one long single-threaded loop in two cases. The first is work that splits into independent pieces: several sources to research, many files or records to process, or any request shaped like "look into N things, then summarize." The second is a single piece of work whose reading would fill the agent's context.